Turning a new PDF into a form that people can sign is possible through Claude: the user uploads the file, and a signable form is created with auto-detected fields. When the needed template already exists, it can be found by searching on its name. The Claude marketplace listing for the DocuSeal plugin describes both of these abilities.